After a critical bug in another dependency sat unanswered for weeks, Aisha, an on-call lead, wants to know how fast problems get attention before she approves a Model Context Protocol (MCP) library for production.

The Tier 1 ("fully supported") maintenance requirements in SEP-1730, the MCP SDK tiering proposal created on 2025-10-29, give her numbers. Maintainers of a Tier 1 SDK must acknowledge and triage issues within two business days and resolve security and critical bugs within seven days. They must also clearly document the stable release and the SDK's versioning.

The two clocks differ: the two-business-day limit covers acknowledgment and triage, while the seven-day resolution limit applies to security and critical bugs. Aisha can record both in her approval checklist, noting that SEP-1730 is a Final, historical record and that the current MCP specification and changelog take precedence on later changes.